**First time scripting our organization setup. How do I make a new RBAC group, and how do I check which ones already exist, in the Anthropic TypeScript SDK?**

Use `client.organization.rbacGroups`, which covers your organization's RBAC (role-based access control) groups. Creating and listing both take a params object and no ID argument.

```ts
const groups = await client.organization.rbacGroups.list({ ...params });
const group = await client.organization.rbacGroups.create({ ...params });
```

`list` issues GET /v1/organizations/rbac_groups and hands back an `RBACGroupsPageCursor`. `create` issues POST /v1/organizations/rbac_groups and hands back the `RBACGroup`. Watch the casing: the client property is `rbacGroups` with a lowercase prefix, while the type names start with uppercase `RBAC`.